A freelance-minded illustrator at a publishing house pays for his own Claude Pro account, registered with his work email address. He hears that the company has turned on single sign-on (SSO), which is login through the company's identity provider, and that his department wasn't added to the SSO application. He wonders whether he can still get in tomorrow.

The answer depends on one setting. As long as "Require SSO for Claude" is not enabled, he signs in to his existing account by choosing "Continue with email." This applies to existing Free, Pro, Team, Max and Ultra accounts on the company's verified domain whose users aren't in the SSO application. If the organization does enable "Require SSO for Claude," he will be unable to access the account, although it won't be deleted.